**Q: Am I right that a Claude Code plugin with no hooks module still loads under `allowManagedModsOnly`?**

Yes, outside a dev-mods folder. The `sec-default` plugin, which enforces this managed option, passes a plugin with no hooks module and also a module that scans empty. Neither has a hook or a `$`, the only way a module touches anything.

A plugin in a dev-mods folder, where the mods Claude writes go, is treated more strictly and refused whole. None of its command hooks, MCP or LSP servers, skills, commands, agents, output styles, themes, monitors, settings or `bin/` takes effect. One thing outlasts the refusal: a monitor armed before a later refusal runs on.